`event.Error.Message` holds the text of an error that a Claude Managed Agents session reports on its event stream. In the Anthropic Go SDK (beta namespace) the field belongs to `anthropic.BetaManagedAgentsSessionErrorEvent`. Print or record the message and let the loop carry on, because the session's work can stay open after the error arrives.

```go
switch event := current.AsAny().(type) {
case anthropic.BetaManagedAgentsSessionErrorEvent:
    fmt.Printf("\n[Error: %s]\n", event.Error.Message) // no break out of the loop
}
```

`current` here is the value from `stream.Current()`.